Two colleagues in a marketing agency ask their team lead for training. One has never sent Claude a message. The other chats with it every day but has only ever typed questions into a blank conversation and suspects she is missing a lot.

The lead can point both to Claude 101 on Claude Academy, which is meant for anyone getting started with Claude at work. For a new user, it is a guided path from first message to confident daily use. For an existing user, it is a structured tour of projects, artifacts, skills, Connectors, Enterprise Search, and Research. Both can take it with a Claude account on any plan. Trying Research hands-on requires a Pro, Max, Ultra, Team, or Enterprise plan, and Enterprise Search requires Team or Enterprise.